**How to Set Up a Retail AI Center of Excellence**

A center of excellence is a specialized team dedicated to sustaining and expanding AI capabilities. Anthropic's Enterprise AI Transformation Guide for Retail lists such centers among three requirements of Step 3, "Scale impact," which covers the shift from successful pilots to enterprise-wide transformation. The other two requirements are structured training programs that build genuine AI capability and governance that scales with adoption while preserving brand consistency and customer privacy. The steps below follow the guide's recommendations.

1. **Define the center's work.** The team should develop best practices for implementing AI across functions, so that approaches stay consistent and knowledge is shared. It should provide technical support and troubleshooting when users meet challenges, and it should experiment systematically with new use cases.

2. **Make accountability clear.** The guide recommends building clear accountability into the structure of the center.

3. **Draw members from across functions.** Cross-functional representation is what the guide recommends to prevent siloed thinking.

4. **Recruit technical architects.** These members understand system integration and data flows.

5. **Bring in domain experts from each major function.** Their job is to translate business needs into AI opportunities. The guide names merchandising, marketing and operations as areas whose experts belong in the center.

6. **Add data scientists.** They optimize model performance and identify emerging capabilities.